`hold_key` is an action in the browser toolset of the Claude Messages API. It holds a key, or a key chord, down for a duration and then releases it. The action's input type is `BrowserHoldKeyInput`. Key names are the same ones that the browser `key` action accepts, and a chord is written with the same "+" syntax, which combines modifiers with a key. This input holds the chord "ctrl+a" down for two seconds:

```json
{
  "text": "ctrl+a",
  "duration": 2
}
```